**What governs whether Anthropic releases account records**

When someone asks on what basis account records can be handed over, the answer has two parts: applicable law and the company's Terms of Service. Anthropic PBC discloses account records solely in accordance with these. An investigator who emails Anthropic a request for records should therefore expect the company to disclose them only in a way that is consistent with both its Terms of Service and the law that applies.